**Does a Claude fallback continue from the streamed text?**

It can. If a streamed response ends with `stop_reason: "refusal"` after some output has arrived, and the refusal permits it, the next model carries on from the partial output. That continuation form isn't guaranteed to be accepted: when the Claude API turns it down, the retry goes out once without it. Both steps are performed by the client-side refusal fallback middleware, a beta component of the Claude SDKs that retries refused Create a Message calls on the models in your list.